# Incident Review: Four Routes to Unwanted Managed Agents Resources

A hypothetical team audits its Claude Managed Agents workspace and finds far more agents and environments than it meant to have. An agent is the reusable config (model, tools, system prompt) and an environment is the sandbox config. Four separate mistakes explain the clutter.

**A lockfile left behind.** `ant apply`, the `ant` CLI command that syncs definition files, records the IDs it creates in `claude-lock.json`. The team committed its definitions but not that file, so applying from a fresh clone produced duplicates. *Fix:* keep `claude-lock.json` next to the definitions and commit both. Copy IDs such as `resources["./agents/support.md"].id`, keyed by the path shown in the plan, into the app's config or env vars once, so the running app never needs the lockfile.

**A file for an environment that already existed.** A new agent was meant to share a sandbox, yet someone wrote `environments/support.yaml` for it, which created a second environment. *Fix:* write only `agents/support.md` (YAML frontmatter for `name`, `model`, `tools`, `mcp_servers` and `skills`, with the system prompt as the body) and give the existing `env_...` ID wherever an environment is named.

**`ant apply .`** A directory argument is walked, so a Claude Code plugin's `agents/*.md` and `skills/*/SKILL.md` files became resources as well. *Fix:* list each file by name.

**Creation on the hot path.** A Python script called `agents.create()` right before `sessions.create()`, adding an agent on every run. This is the #1 Managed Agents anti-pattern. *Fix:* treat SDK setup as a one-time step, `environments.create()` followed by `agents.create()`, and save the IDs. When everything must live in one script, guard the creation:

```python
import os

if not os.getenv("AGENT_ID"):
    # ONE-TIME SETUP - run once, save the IDs
    ...  # environments.create() -> agents.create()
```